A solo developer is adding Claude to a podcast archive so that listeners can search old episodes. She has one search function and has begun writing a loop that spots Claude's requests, calls the function and packages the answer. Nothing about that execution is special.

The tool runner in the Claude SDK already covers this case. It executes the tools that Claude calls and returns their results to the API automatically.

Writing the loop by hand is the alternative for applications that need custom control over tool execution. That route means reading each `tool_use` block (Claude's request to run a tool), running the named tool with the block's `input`, and replying with a matching `tool_result` block, including when the tool fails. The podcast search needs no such control, so the tool runner fits.